**Q: Is there anything in Anthropic's Bio-Research plugin for coming up with research ideas, or is it all database lookups?**

There is. The Bio-Research plugin, in Anthropic's knowledge-work-plugins repository on GitHub, includes a skill named scientific-problem-selection. One of that skill's reference files is titled "Intuition Pumps for Scientific Problem Ideation", and its purpose is to help scientists generate high-quality research ideas. It goes about this in two ways. First, it supplies systematic prompts, which it calls "intuition pumps", to get a scientist thinking along productive lines. Second, it identifies common ideation traps, the mistakes that people tend to make when they choose what to work on.